**myiDecide Builder: developer tier**

The myiDecide Builder plugin, made by iDecide Interactive for building and editing interactive myiDecide presentations, shows the developer tier "Verified" on its Claude marketplace listing. The marketplace defines the tier in these words: "Verified plugins come from developers whose identity Anthropic has verified." The label on myiDecide Builder therefore means that Anthropic has verified the identity of the plugin's developer.